A developer at an architecture firm handles failed plugin uploads by searching the error text for the word "name". The check is fragile, and it doesn't reveal which existing plugin is in the way.

The Plugins API for Claude Enterprise organizations provides structured fields. Errors follow the standard Claude API error shape. When one status has several causes that need different handling, the error also carries `error.details.error_code`, plus `error.details.plugin_id` or `error.details.plugin_version_id` when the cause involves one:

```json
{
  "type": "error",
  "error": {
    "type": "invalid_request_error",
    "message": "...",
    "details": {
      "error_code": "plugin_name_taken",
      "plugin_id": "plugin_01Hq3vX8kZcN2mB7pR4tY9wL"
    }
  },
  "request_id": "req_018EeWyXxfu5pfWkrYcMdjWG"
}
```

Her code can branch on `error_code`, and here `plugin_id` identifies the plugin that holds the name. It should fall back to the HTTP status when no code is present. Logging `request_id` from the response body gives her the value to quote when contacting support.